A school's communications officer has an agent that drafts a weekly parent newsletter. The holidays are starting, and she wants to stop it for three weeks without losing the setup, then try new instructions before term begins.

A scheduled deployment in Claude Managed Agents has three lifecycle actions. Pausing suppresses future triggers and sets `paused_reason`, while sessions already running continue. Unpausing resumes from the next occurrence with no backfill, so three skipped newsletters will not appear at once. Archiving is terminal, which makes it the wrong choice for a break.

Manual runs stay allowed during a pause. This call fires a run immediately:

```
POST /v1/deployments/:id/run
```

It is a way to test before committing to the schedule, so she can check a draft and then unpause.